When a streamed answer from the Claude Messages API needs current information from the web, such as today's weather, the request has to offer Claude a search tool. You do that through the `tools` list of the streaming request, adding an entry whose type is `web_search_20250305` and whose name is `web_search`. In the Python SDK, the argument looks like this:

```python
tools=[{"type": "web_search_20250305", "name": "web_search", "max_uses": 5}]
```